Developers who sign in to their organization from Claude Code may start sending telemetry to the organization's OpenTelemetry collector without being asked. Prompts and responses can be part of it, depending on the **Content capture** selections, so admins should let developers know. A second effect is that another collector, named in the computer's own managed settings, no longer receives this data. Both effects follow from filling in the **OTLP endpoint** field on the **Telemetry & updates** page of the Enterprise Admin Console.